**`sandboxwarmpools` access in cma-dispatcher's Role**

`sandboxwarmpools`, in the `extensions.agents.x-k8s.io` API group, is a resource that `cma-dispatcher` only reads. `cma-dispatcher` is Anthropic's Kubernetes process that polls a CMA environment's work queue and gives each session a sandbox pod. On the claim path (`-claim-mode sandbox_claim`), where it creates SandboxClaims naming `spec.warmPoolRef`, its namespaced Role needs a single verb on `sandboxwarmpools`: `get`. On the direct path (`-claim-mode direct`) it uses no warm pool and needs no access to the resource.